"AI Fluency: Framework and Foundations", a Claude Academy course on working with AI, lists among its key takeaways that the most powerful outcomes emerge when humans and AI build on each other's strengths. The takeaway appears in the concluding lesson, next to the recap of the course's four core competencies: Delegation, Description, Discernment, and Diligence.